A new sales development rep freezes whenever a prospect pushes back on price, and he loses mornings to looking up companies and arranging calendars. He asks his manager whether their software vendor plans to help before and between calls, and not only afterward.

If the vendor is Attention, Anthropic's case study describes that direction. At the time of the case study, Attention was expanding into a new generation of autonomous agents that go beyond analysis to actively participate in workflows. It named three activities: proactively scheduling meetings, researching prospects before calls, and helping reps practice objection handling through AI-powered role-play. These were described as an expansion under way. Attention uses Claude as its reasoning engine, and Stewart White, its VP of Growth, said: "We view Anthropic as a core infrastructure partner in our mission to automate the sales stack."